**Offboarding a bucket from EFS: what should the ticket say?**

*Writing steps for our infra team. My draft is one line: "remove Anthropic's permissions."*

That line skips two things. First, state the consequence: Enterprise Frontier Safeguards (EFS), which is in beta, requires customer-owned storage, so a workspace that stops using customer-owned storage is no longer on EFS.

Second, fix the order. Once you have stopped using the bucket, delete its storage destination if you're able to. When you can't delete it, the next step is a conversation with your Anthropic account team, and it must happen before anyone removes Anthropic's access. Old data doesn't waive this: the same rule holds when every object in the bucket has passed the retention period.